**Getting entity clusters back as typed Python objects**

To receive groups of merged entity names as validated objects instead of text that needs parsing, describe one group as a preferred name plus a list of aliases, then wrap those groups in a list. The Claude Cookbook knowledge graph guide does this with structured outputs in the Anthropic Python SDK: two Pydantic classes, `Cluster` and `ResolvedClusters`, and the method `client.messages.parse()`. Its `SYNTHESIS_MODEL` constant is `"claude-sonnet-5-5"`, written out in this helper, which takes the finished clustering prompt.

```python
import anthropic
from pydantic import BaseModel

client = anthropic.Anthropic()

class Cluster(BaseModel):
    canonical: str
    aliases: list[str]

class ResolvedClusters(BaseModel):
    clusters: list[Cluster]

def cluster_names(prompt: str) -> list[Cluster]:
    response = client.messages.parse(
        model="claude-sonnet-5-5",
        max_tokens=4096,
        messages=[{"role": "user", "content": prompt}],
        output_format=ResolvedClusters,
    )
    return response.parsed_output.clusters
```